**After `/claude-security triage` finishes, where do the results end up? I'd like something machine-readable too.**

Vulnerability Triage, the Claude Security plugin feature in Claude Code that checks an existing list of findings against your code, creates a new `CLAUDE-SECURITY-<timestamp>/` directory and writes two files there:

* `FINDINGS-TRIAGE.md` is the report that you read.
* `FINDINGS-TRIAGE.sarif` sits beside it and contains your list with the triage's verdicts added.

The SARIF file is the machine-readable one you're after. In the Markdown report, rejected findings are grouped under **Not validated**. Go through those yourself, as a real finding with only a few words of description is more likely to be rejected.